# Design note: authentication with desktop extensions

**Context.** A team plans to give Claude Desktop access to internal services. The option under review is a desktop extension, an installable package that runs a Model Context Protocol (MCP) server locally on each user's machine.

**Network position.** The extension operates inside the corporate network boundaries and acts with the authenticated context the user already has. No additional firewall rules are required for it, and no VPN configuration has to be set up.

**Credentials.** Existing single sign-on (SSO) and browser sessions are picked up automatically. The team has no tokens to manage, and credentials stay securely on the user's device.

**Patterns other enterprises use.** Two patterns are relevant to this design:

1. *Secure proxy.* The desktop extension stands in front of an internal MCP server. The organization keeps complete control over access, authentication and audit logs and maintains its zero-trust architecture.
2. *Development tools and databases.* The extension connects Claude securely to these systems while the organization retains complete control over authentication, authorization and audit logging.

**Recommendation.** If the team already runs internal MCP servers, the proxy pattern suits it, because Claude Desktop reaches those servers through a locally running extension and the team stays in charge of who gets access and of the audit logs. If the main goal is to let engineers use Claude with their development tooling and databases, the second pattern applies. In either case the extension works with the sign-in that users already have.